# Briefing: controlling a run of the computer-use-best-practices agent

**Subject.** The computer-use-best-practices quickstart in Anthropic's claude-quickstarts repository is an instructional macOS agent with full control of the mouse, keyboard and screen. Its README says to run it inside a disposable macOS VM.

**Starting.** The command `python -m computer_use "open TextEdit and type hello world"` opens an interactive session. A safety banner and a check of macOS permissions come before the agent loop.

**Flags.** The README lists these as useful:

- `--model {claude-haiku-4-5,claude-sonnet-4-6,claude-opus-4-6,claude-opus-4-7}`
- `--thinking {off,low,medium,high,max}`
- `--max-iters N`
- `--skip-preflight`

**Settings.** Any field of the `Config` dataclass in `constants.py` can change without an edit to that file. One route is a TOML file, copied from `config.example.toml` and named by `CU_CONFIG`. The other is a per-field variable of the form `CU_<FIELD_NAME>=value`, such as `CU_JPEG_QUALITY=85` or `CU_ENABLE_BROWSER_USE_TOOLS=false`. Per-field variables are applied on top of the TOML file and take precedence. Either route works from `.env` or from the shell.

**Leaving the desktop alone.** Prefixing the command with `CU_ENABLE_COMPUTER_USE_TOOLS=false` removes the `computer` tool altogether and makes the run browser-only:

```bash
CU_ENABLE_COMPUTER_USE_TOOLS=false python -m computer_use "..."
```

**Stopping and continuing.** The loop keeps going for as long as the model calls tools. Once it stops, the terminal shows `you >` and accepts a follow-up message. Pressing Ctrl-C at any moment interrupts the current turn and brings up that prompt. Entering an empty line at the prompt ends the session.